Claude Platform on AWS gives AWS customers an Anthropic-operated option for using Claude, and it is billed through AWS Marketplace. It stands apart from Claude in Amazon Bedrock, which serves the Messages API on the `bedrock-mantle` endpoint and runs on infrastructure that AWS manages. The operator is the distinguishing point: Anthropic for Claude Platform on AWS, AWS for the Bedrock endpoint.